Going from 25 cases to 100, with each case still run twice, cuts the uncertainty on a pass/fail eval of a Claude API application from roughly ±14 points to roughly ±7. Four times the cases halves the figure because it shrinks with the square root of cases (n) multiplied by reps (R). This quantity, the half-width of the paired-difference 95% confidence interval, is called the noise floor, and for pass rates it comes to approximately `1/sqrt(n·R)`.